**How Claude Code classifies a hook's stdout**

An array like `[1, 2]` or a string like `"done"` is valid JSON, yet Claude Code reads either as plain text when a non-async hook prints it, since the output isn't enclosed in curly braces. A braced block with broken syntax, such as `{"continue": }`, is handled as a parse failure. Only a lone object, which may span multiple lines and have whitespace before or after it, qualifies as the hook's JSON output and has its fields considered.